**Q: No ERP or maintenance connector here, just exports. Can I still run `daily-production-report` from Claude for Manufacturing, and will it write to our systems?**

You can run it. The `daily-production-report` skill works on export-only data, and it writes nothing to any system of record. What it does require is a consolidated dataset from the plugin's `data-consolidate` skill, which is its primary input.

Connectors add to that when they are present. With an ERP connected (Oracle NetSuite or Infor M3), the skill reads it for standard cost and open work orders. With a CMMS (maintenance management system) connector, for which Limble is the worked example, it reads maintenance work orders in progress. Without that connector, it uses the maintenance export.